An online bookstore is launching a new storefront in the repository `acme/web`, and the web team wants Claude to make changes there from Slack. The engineer handling the request is about to send just the new name.

That would remove the existing entries. In the Claude Tag API (beta, Claude Enterprise organizations only), an update replaces each list that is sent for a Claude Tag Bundle, which gives Claude GitHub repository access wherever it is attached in Slack. Adding a repository means sending every current entry plus the new one.

The write access list currently holds `acme-labs/*` and `acme/api`, so the Python SDK call is:

```python
client = anthropic.Anthropic()

result = client.beta.organization.claude_tag.bundles.repositories.update(
    "capp_011CZkZjLP1cWxj5EtMmdgbq",
    repositories=["acme-labs/*", "acme/api", "acme/web"],
)
```

The response holds both lists: `repositories` with `acme/web` now included, and `read_only_repositories`, which was kept because the request didn't send it.